**Walkthrough: recording a prompt edit as `v1`**

Your Claude app has a baseline eval from `/claude-api build-eval`. Until now the report needed only `results.jsonl` and `traces/`. You have just rewritten the system prompt, kept in `prompt.txt`, and want to compare it with the baseline. Adding `v1/`, whether you do it yourself or `/claude-api hillclimb` does it, brings more files into play for the claude-api skill's report builder.

```
v1/
  results.jsonl
  traces/
  change.md
  change.patch
  prompt.before.txt
  prompt.txt
  summary.json
```

1. **Snapshot the edit.** Put the old and new versions in the variant directory as `prompt.before.txt` and `prompt.txt`. The pattern is `<name>.before.<ext>` plus `<name>.<ext>`, repeated for each edited file. These pairs give the report its cumulative diff versus the baseline, which is unavailable without them.
2. **Cut the patch.** Save a unified diff of the edited harness files as `change.patch`, made against your real source paths. The Harness Changes panel shows no diff view if the patch is missing.
3. **Explain the change.** In `change.md`, state what you altered and why. Make the first non-heading line short, because it serves as the variant's one-line description. Leave the file out and readers see a metric shift with no stated cause.
4. **Optionally add `summary.json`.** Its keys are `description`, `label`, `target` and `suspicious`. The `target` is one of `system_prompt`, `skill`, `tools` or `code`, and this edit calls for `system_prompt`. If you omit the file, the report falls back to the first line of `change.md`.